**Our Claude for Government org ran out of shared credits, or maybe hit a spending cap. Who fixes that, and does waiting help?**

Tell your organization owner in both situations. What happens next depends on which of the two it is.

If the shared credit balance, which organizations draw from on a self-managed seat tier, has been spent, the fix is for Anthropic to add credits to the account.

If the organization has reached the spend cap that a tenant administrator set, there are two ways out: the block clears when the cap resets, or when a tenant administrator raises the cap. Waiting can therefore resolve a reached spend cap, while a spent balance needs the added credits.